To become part of a working support workflow, a script that classifies and routes tickets with Claude needs more than its standalone form. This holds whether webhook events from the ticketing system trigger it (the push-based approach) or it collects tickets on a timetable (the pull-based approach). The step common to both designs is wrapping the routing script in a service.